### `curl -I https://api.anthropic.com` as a Claude Code connectivity check

This command confirms whether the API host is reachable when Claude Code reports a connection error such as `Unable to connect to API`. Run it from the same shell you use for Claude Code:

```bash
curl -I https://api.anthropic.com
```

On Windows PowerShell, add the `.exe` extension so that the built-in `Invoke-WebRequest` alias is not used:

```powershell
curl.exe -I https://api.anthropic.com
```

If `curl` succeeds while Claude Code keeps failing, the cause is usually something between the runtime and the network.